**Q: Does Claude Code's self-hosted Agent Proxy decrypt model calls, or does it only tunnel them to Anthropic?**

It decrypts them, with one exception. A session's API calls to Anthropic include model calls, claude.ai connector calls, and the session's transcript. The proxy decrypts these calls, and on some API routes, model calls included, it redeems the session's token for its Anthropic token, meaning a token that the Anthropic API accepts directly.

The exception covers a session whose tokens also work without the proxy, such as one on a runner that registers directly. For that session, the proxy can pass the connection through without decrypting it.